To stop a Claude Enterprise group from spending out of its shared monthly pool, an admin opens the group's "Edit limits" options and enters $0 as the pooled budget, which freezes the group. To lift enforcement while keeping the number for later, the choice is "Paused," and selecting "Set amount" turns enforcement back on. To get rid of the pool, the choice is "No pooled budget." The pool also disappears if the group's spend limit is removed. Pooled group budgets are in beta.